Preventing race conditions is the stated reason that the Redis-cached Server-to-Server OAuth example in the partner-built Zoom plugin (anthropics/knowledge-work-plugins) keeps a Zoom access token for less than its full lifetime. Zoom's token response includes `expires_in`, and the app subtracts 10 seconds from it when setting the Redis time to live, calling `redis.setex('access_token', expires_in - 10, access_token)`. The cached copy therefore disappears before the token itself expires. In the example's list of benefits this margin appears as the "10-second buffer".